**Preflight checklist for an agent that keeps notes and spawns subagents**

Suppose a Claude-powered agent writes notes to a memory store, reuses them later, and hands subtasks to subagents. You plan to hill-climb it: edit, rerun a fixed eval, repeat. Where you can choose among evals or slices, take the one with the most signal per token. That means the tuned mechanism drives the score, variance between runs is low at small rep counts, and the mechanism can be inspected. Work through these items before round 1.

- [ ] **Turn the mechanism off and rerun.** If you intend to tune how the agent uses its notes, disable the memory store and run the eval again. A score that barely drops means this eval is not measuring the memory, and tuning it will never register.
- [ ] **Follow each knob down to the subagents.** Confirm that the model, effort or prompt you are changing arrives at every subagent. A knob that silently stops short makes every round on it a no-op.
- [ ] **Open a trace and look for subagent turns.** They need to be captured along with the main agent's.
- [ ] **Compare the baseline's reps.** They should land close together without needing many of them.
- [ ] **Ask what evidence a win would leave.** A note that the agent wrote and later reused, or a tool-call trace, shows why a variant scored higher. Prefer that to a black-box delta, which cannot be attributed to a cause and may not generalize.